A bioinformatics programmer notices that her cloud environment's short list of permitted domains includes neither PyPI nor the MCP server her agent uses. She asks whether the container can reach them anyway.

That depends on two Booleans in the limited networking policy, which the `anthropic_beta_environment` data source in the Anthropic Terraform provider (public beta) reports as read-only values. `allow_mcp_servers` permits outbound access to MCP server endpoints configured on the agent, beyond those listed in `allowed_hosts`, the list of domains the container can reach. `allow_package_managers` permits outbound access to public package registries (PyPI, npm, etc.) beyond those listed in `allowed_hosts`. The host list alone therefore does not show everything that is permitted.

```hcl
variable "environment_id" {
  type = string
}

data "anthropic_beta_environment" "lab" {
  environment_id = var.environment_id
}

output "limited_policy" {
  value = data.anthropic_beta_environment.lab.config.cloud.networking.limited
}
```